Literal wall-clock matching is the rule that Claude Managed Agents scheduled deployments (beta) follow for daylight saving time. A scheduled deployment starts an agent session on a cron schedule, and its cron expression is compared with the local clock of the configured timezone. With the expression `"0 20 * * *"` and the timezone `America/New_York`, the deployment fires at 8:00 PM local time whether New York is on EST or on EDT.